Kwame, a data engineer, syncs the catalog of Claude models into an internal inventory table. His job makes one request, stores 20 rows and stops, and he wants to know how to ask for whatever comes after them.

The Claude API's List Models endpoint (beta, `GET /v1/models`) pages with cursors and returns 20 items per page by default. Each response includes `last_id`, the last ID in the `data` list. Passing that value as the `after_id` query parameter returns the page of results immediately after that model.

His job should read `has_more`, the boolean that reports whether more results remain in the requested direction, and request again while it is true. Since `last_id` is a string or null, he checks for null before using it.

```bash
curl "https://api.anthropic.com/v1/models?after_id=$LAST_ID" \
    -H 'anthropic-version: 2026-10-21' \
    -H "Authorization: Bearer $ANTHROPIC_API_KEY"
```

Here `$LAST_ID` holds the previous response's `last_id`.